**Saved Searches and Lists in Harmonic for Claude: A Comparison**

Harmonic, a listing in the Claude marketplace with the tagline "Discover, research, and enrich companies and people," can be added to Claude from claude.com/marketplace/plugins/harmonic. Two of its tool families deal with collections of records: saved searches and lists. They differ in what they cover and in what their tools are named to do.

**Saved searches** have seven tools. One of them, `list_saved_searches`, stands alone. The other six come in pairs, with a `results` tool and a `net_new` tool for each kind of record:

| Record type | Results tool | Net-new tool |
|---|---|---|
| Companies | `get_saved_search_companies_results` | `get_saved_search_companies_net_new` |
| People | `get_saved_search_people_results` | `get_saved_search_people_net_new` |
| Investors | `get_saved_search_investors_results` | `get_saved_search_investors_net_new` |

**Lists** have six tools, three for each kind of record:

| Record type | Create | Add | Get entries |
|---|---|---|---|
| Companies | `create_company_list` | `add_companies_to_list` | `get_company_list_entries` |
| People | `create_people_list` | `add_people_to_list` | `get_people_list_entries` |

**Coverage.** Saved-search tools span companies, people and investors. List tools exist for companies and people, and none is named for investors.

**Actions.** The Harmonic listing speaks of access to saved searches, and every saved-search tool name begins with `get` or `list`. For lists it speaks of creating and managing, and the tool names include `create` and `add` as well as `get`.